Someone missing from an identity provider's directory won't be shown that provider on the Claude sign-in page when it's set to "Only people in its SCIM directory". Two paths remain reachable: the provider's tile in its app dashboard and one-click sign-in in Claude Desktop. Neither grants access. In parent organizations using the split domains beta (centralized management, on Enterprise plans and Claude Platform), the person is turned away after signing in, and the page they land on says "Access managed by your organization".